To let Claude know how a repository's tests are run and which checks count when it watches a pull request through Claude Code's `/ship` or `/steward`, write the guidance into `.claude/skills/steward/SKILL.md` under the repository's top folder. If you create or change that file in the middle of a watch, the watch ends. The actions that Claude Code blocks during a watch remain blocked whatever the file says, and a line that installs or downloads something can be skipped. An organization's PR Steward agent takes instructions from this file too.